Planning a small storage wrapper for a karaoke venue's playlist service, a developer sketches what it has to do: hand song lists to an agent, find what the agent produced, inspect a file, pull it down, and clear out stale ones. The open question is how much of this needs custom plumbing.

The Files API on Claude Platform covers each step for Claude Managed Agents work. It manages files used as session resources and files that an agent wrote to `/mnt/session/outputs/`. Five operations sit under the beta namespace `client.beta.files`, written here in TypeScript SDK syntax:

```ts
client.beta.files.upload({ file })        // POST   /v1/files
client.beta.files.list({ scope_id, betas: ["managed-agents-2026-04-01"] }) // GET /v1/files?scope_id=...
client.beta.files.retrieveMetadata(id)    // GET    /v1/files/{id}
client.beta.files.download(id)            // GET    /v1/files/{id}/content
client.beta.files.delete(id)              // DELETE /v1/files/{id}
```

`download` returns a `Response`. Without `scope_id`, `list` returns all files uploaded to the account, so the wrapper should pass it when it wants one session's outputs.